**Choosing rollup rule candidates in the TRES Finance plugin**

A rollup rule in TRES Finance consolidates repetitive sub-transactions into one aggregated entry per interval, daily or monthly, for cleaner ERP integration. The `tres-rollup-rules` skill, part of the TRES Finance plugin for Claude Code, finds candidate rules in an organization's own data and tells Claude to weigh five criteria: coverage, a discriminating filter, interval, existing rules and overlap. For every candidate, Claude also notes why that combination was chosen.

Coverage means that each rule should claim a meaningful share of its group. The discriminating filter is optional. According to the skill, the four key fields (wallet, asset key, platform and direction) together with `fees` fully define most rules. A narrowing filter such as methodIds, amount bounds, a counterparty or `subtxType` belongs in a rule only when it sharpens a heterogeneous group. Many good rules use none, and the skill singles out `subtxType` as something not to add reflexively.

Volume sets the interval. A high-frequency group, one with more than about 500 sub-transactions, gets DAY, and any other group gets MONTH.

Overlap is a soft criterion. Two rules on the same wallet, asset key, platform and direction whose filters are not disjoint can claim the same sub-transactions. The skill says this is not fatal, because the engine processes rules deterministically by id (the primary key), so a shared sub-transaction always goes to the same rule. Non-overlapping rules are preferred, but an overlap is recorded as a note and does not block a candidate.